A Claude data export provides a copy of a user's data, but it is not a migration tool. Exported data can't be imported into another personal Claude account, and Anthropic does not support migrating data between personal accounts. The situation differs for someone joining a Team or Enterprise organization under the same email address, who can bring much of their work into the organization's workspace without an export.